**How many tools does the Pennylane connector give Claude, and which ones start with "get"?**

The Pennylane connector for Claude lists 24 tools for reading data from the Pennylane accounting platform. Sixteen have names beginning with "get":

- `get_changelog`
- `get_company`
- `get_context`
- `get_customer`
- `get_customer_invoice`
- `get_entry`
- `get_financial_report`
- `get_journal`
- `get_ledger_account`
- `get_product`
- `get_supplier`
- `get_supplier_invoice`
- `get_supplier_payment`
- `get_tax_returns`
- `get_transaction`
- `get_vat_returns`

The other eight have names beginning with "list". The connector as a whole is read-only and can't create, modify or delete Pennylane data.